Andre, who manages observability at a retailer, split the telemetry setup for Claude Desktop 3P across two groups. One group's settings hold one part, and another group's settings hold a different part. He expected staff in both groups to get the two parts merged, but the second part never arrives.

The Enterprise Admin Console doesn't merge these across permission policies, its ranked per-group settings. Five items are each taken from a single policy: OpenTelemetry settings, the token limit, the banner, Auto mode rules, and Claude.ai data import settings. For each one, only the user's highest-ranked policy that sets any part of it applies. Whatever that policy leaves unset keeps the organization-wide value, and lower-ranked policies don't fill it in.

Andre should put every OpenTelemetry value that must differ for these users into the higher-ranked policy, or set the shared parts organization-wide.